`<examples>` is the outer XML tag for a group of samples in a Claude prompt, and `<example>` wraps each single sample. The tags let current Claude models, including Claude 4.6 and later models and Claude Haiku 4.5, distinguish examples from instructions. A prompt with two samples looks like this:

```xml
Write a one-line title for the article.

<examples>
  <example>First sample title</example>
  <example>Second sample title</example>
</examples>
```